**`client.Beta.Skills.Versions.Download` (Anthropic Go SDK)**

`client.Beta.Skills.Versions.Download` fetches the content of one skill version. This beta method of the Anthropic Go SDK calls GET /v1/skills/{skill_id}/versions/{version}/content. It takes a context, the `version` string and an `anthropic.BetaSkillVersionDownloadParams` value. Unlike `Versions.Get`, which returns the typed `*anthropic.BetaSkillVersion`, `Download` returns a raw `*http.Response`.

```go
client.Beta.Skills.Versions.Download(ctx context.Context, version string, params anthropic.BetaSkillVersionDownloadParams) (*http.Response, error)
```